**Q: We use Claude on Google Cloud, the Anthropic-managed kind. How is the URL built for listing one workspace's rate limits? I can't tell where my project fits.**

The project comes near the start, ahead of the Claude API path. On Google Cloud (Anthropic managed), List Workspace Rate Limits is a GET request to:

```
https://claude.googleapis.com/v1/projects/$ANTHROPIC_GOOGLE_CLOUD_PROJECT/locations/global/claudeOrganization/invoke/v1/organizations/workspaces/$WORKSPACE_ID/rate_limits
```

Read it in three parts. After the host `claude.googleapis.com` comes the Google Cloud prefix, made of `/v1/projects/` with your project and `/locations/global`. Next is `/claudeOrganization/invoke`. Last is the ordinary Claude API path, `/v1/organizations/workspaces/$WORKSPACE_ID/rate_limits`, where `$WORKSPACE_ID` is the workspace you are asking about. The URL therefore contains `/v1` twice, once in the prefix and once in the Claude API path.